# Structured answers from Claude inside an email-agent listener

In the email-agent demo of Anthropic's claude-agent-sdk-demos repository, a listener is a TypeScript handler triggered by an event, and its `ListenerContext` offers `callAgent` for requesting a structured response from Claude. The example `smart-classifier.ts` (id `smart_classifier`, name "AI Email Classifier") calls it on each `email_received` event to categorize the message.

Three inputs shape the call. The prompt supplies the sender, the subject and a body trimmed to 500 characters with `email.body.substring(0, 500)`. The schema is a JSON Schema object with `properties` and `required`. The model is `"haiku"`, chosen in this example for fast classification. The type parameter, an interface named `ClassificationResult`, mirrors the schema so that the handler reads typed fields.

```typescript
const classification = await context.callAgent<ClassificationResult>({
  prompt,
  schema: {
    type: "object",
    properties: {
      category: { type: "string", enum: ["urgent", "newsletter", "personal", "work", "spam"] },
      priority: { type: "string", enum: ["high", "normal", "low"] },
      suggestedAction: { type: "string", enum: ["archive", "star", "label", "none"] },
      reasoning: { type: "string" },
      suggestedLabels: { type: "array", items: { type: "string" } }
    },
    required: ["category", "priority", "suggestedAction", "reasoning"]
  },
  model: "haiku"
});
```

The `enum` lists restrict three fields to fixed vocabularies that the handler can compare against. `reasoning` is free text. `suggestedLabels` is an array of strings left out of `required`, which makes it optional.

That optional field explains how the handler treats mail that is not spam. It checks that `suggestedLabels` is present before looping over it and calling `context.addLabel(email.messageId, label)` for each entry. It calls `context.starEmail(email.messageId)` when `suggestedAction` equals `"star"`. Only a classified priority of `"high"` produces a notification, which is sent at high priority and contains the uppercased category, the subject and the reasoning.